**`data_residency.allowed_inference_geos`**

`allowed_inference_geos` is a read-only List of String inside `data_residency` on the `anthropic_beta_workspace` data source of the Anthropic Terraform provider. It holds the inference geo values that the Workspace permits. The API has a value "unrestricted", meaning that all geos are allowed, and Terraform represents it as the one-element list `["unrestricted"]` rather than as a bare string.

```hcl
data "anthropic_beta_workspace" "example" {
  workspace_id = var.workspace_id
}

output "allowed_geos" {
  value = data.anthropic_beta_workspace.example.data_residency.allowed_inference_geos
}
```